A chat application built on the Claude Messages API might append a person's question as one `user` message and, immediately afterward, append another with the late result of an async tool call (a `tool_result` that follows the call's running result). The question now stands ahead of the result. The developer can keep the question by placing it after the results, or can leave it out of the request altogether. Either choice is the prescribed fix when this arrangement returns the 400 error `` `tool_result` blocks must come before other content ``.